**Telling similar Claude API thinking errors apart**

Four 400 errors from the Claude API look alike in a log. Two concern the `signature` that each thinking block carries, and two report a field that isn't allowed where it was placed. In the message paths, `{i}` and `{j}` stand in for the positions of the message and the content block.

| Message | What happened | Remedy |
|---|---|---|
| `messages.{i}.content.{j}.thinking.signature: Field required` | The block was reconstructed and the signature left out | Send the original block from the response |
| ``messages.{i}.content.{j}: Invalid `signature` in `thinking` block`` | The signature is truncated, altered or empty | Keep the signature in full |
| `messages.{i}.content.{j}.thinking.cache_control: Extra inputs are not permitted` | A cache breakpoint sits on a thinking block | Move `cache_control` to a later block |
| `thinking.adaptive.budget_tokens: Extra inputs are not permitted` | A token budget was sent with adaptive thinking | Remove `budget_tokens` and set effort |

The signature pair differs in whether the field is present. "Field required" means it is absent, and there is no way to write a valid thinking block by hand to make up for it. "Invalid" means it is present with bad contents. In streaming code, build the message with the SDK's helper so that the `signature_delta` event is retained.

The "Extra inputs" pair differs in location. A path that starts with `messages` points at a block in the conversation. Moving the breakpoint still caches the thinking, because thinking that comes before the marked block is cached along with it. A path that starts with `thinking.adaptive` points at the request's thinking settings, where adaptive thinking has no budget field.